The one-time dynamic workflow prompt was added to Cowork in Claude Desktop v1.15962.0, released on 2026-06-25. It appeared before Claude ran a dynamic workflow and explained what workflows do. Being a one-time prompt, it was shown once and not ahead of every dynamic workflow that Claude ran in Cowork.